**Q: Five minutes, three slides. What goes on each one, according to the Bio-Research plugin's scientific-problem-selection skill?**

Skill 8 (Integration and Synthesis) titles Slide 1 The Opportunity, which carries the setting, the problem statement, one key figure or schematic, and why it matters. Slide 2, Your Approach, presents the new angle, key experiments or analyses, what makes the work feasible, and decision tree highlights. Slide 3 is Impact and Timeline: what you will learn or enable, success metrics, milestones and your advantage. For design, Skill 8 advises minimal text (bullets are fine), strong visuals, telling a story rather than cataloging facts, and letting your passion show through.